**Q: Am I supposed to regex Claude's reply text to work out which function it wants and with what arguments?**

No parsing of prose is needed, because the Claude Messages API returns the call as structured data. A response that requests a tool has `stop_reason: "tool_use"` and includes a `tool_use` content block with three things: the tool's `name`, a unique `id` for this call, and the structured `input`. In Python:

```python
tool_use = next(block for block in response.content if block.type == "tool_use")
print(tool_use.name)
print(tool_use.id)
print(tool_use.input)
```

In Anthropic's calendar example with `claude-opus-5-6`, the name is `create_calendar_event` and the expected input is `{'title': 'Sync', 'start': '2026-03-30T10:00:00', 'end': '2026-03-30T10:30:00', 'attendees': ['alice@example.com', 'bob@example.com']}`. Keep the `id`, since your result must reference it.